Scoping a Claude Platform on AWS policy to a workspace ARN such as the following does not cover rate limit increase requests, even if the statement's actions include `List*` or `Create*`:

```text
arn:aws:aws-external-anthropic:us-west-2:123456789012:workspace/wrkspc_01AbCdEf23GhIj
```

The actions `ListAccountRateLimitIncreaseRequests` and `CreateAccountRateLimitIncreaseRequest` (both prefixed `aws-external-anthropic:`) apply to the account and must be allowed with `"Resource": "*"`. Check the document of whichever policy you use, including AWS managed ones. The `AnthropicFullAccess` managed policy grants both actions.